**At what size does the Claude API start condensing an old conversation, and do I need to call something when it gets there?**

The default threshold is 150K input tokens, and you make no separate call. The feature is compaction: once it is enabled on your requests and input tokens reach the compaction trigger, the API summarizes the earlier part of a multi-turn conversation on the server automatically.

Compaction is in beta. It is available on Fable / Mythos 5, 5.1 and 5.2, on Opus 4.6 and later, and on Sonnet 4.6 and later. Your remaining job is to preserve the result. The API returns a `compaction` block, and that block has to be sent back on subsequent requests, so store the full `response.content` in your history.